Explaining the same research to Claude again and again, keeping up with new papers, and judging whether a new model is an improvement are three needs with three matching builds: a workspace in which Claude already knows the research, an agent that finds new papers and reports weekly, and a benchmark of five tasks. Learners make all three in the Claude Academy course AI Fluency for Scientists, which is in beta.